Tomasz is the only engineer at a ticketing startup, so alerts wake him at three in the morning. He wants help with the digging, but he does not want fixes going live while he sleeps.

The examples bank in Anthropic's launch-your-agent skill, which helps founders build on Claude Managed Agents, has an archetype for this called "Ops responder with approval". It comes from the sre_incident_responder cookbook. The v0, meaning the version to build today, takes an alert or event, investigates, drafts the fix or pull request, and then stops and waits for human approval. Tomasz stays the one who says yes.

Three next directions follow in the bank: wiring the agent to his alerting webhook so that an alert starts a session, adding custom tools that reach into his backend, and putting `always_ask` gates in place.